**Q: Three rounds of `/claude-api hillclimb`, three edits I was confident in, and the test score only wobbles. Bad luck, or a sign of something?**

A: It's a sign. In the Claude API eval hill-climbing workflow, a loop counts as stalled when two or three consecutive rounds leave the test score inside the noise band (the range that run-to-run variation could explain) even though the changes should have helped. You meet both conditions. Don't write a fourth content edit. Spend the next round categorizing instead: go through the remaining failures on the train split, the cases read while iterating, and sort them by root cause. Some will be content gaps, but others may come from the grader, the harness, the structure of what you're tuning, or variance, and more content won't fix those.